The HIPAA status of Claude Managed Agents (beta) is "Not eligible," and it is defined for all of the product's sub-features. Dynamic workflows are one of those sub-features: they let an agent write a workflow, a program that runs many agents and combines what they return, and start runs of it. They therefore have no HIPAA eligibility either.